The company behind a drone-photography editing guide buys everything through AWS and would like to use a Claude Mythos model. Its developer also wants refusals retried on another model without paying twice to cache long project histories.

Fallback credit, in beta on the Messages API, provides that saving, but Mythos coverage on AWS is narrow. Of the three AWS platforms, only Amazon Bedrock lists a Mythos model for fallback credit, and it is Claude Mythos 5.1. Amazon Bedrock (bedrock-runtime) and Claude Platform on AWS list none. Claude Mythos 5.2 is absent from all three lists.

If the team prefers Claude Platform on AWS, the beta there supports Claude Fable 5.2, 5.1, and 5; Claude Opus 5.6, 5.5, and 5; and Claude Sonnet 5.6 and 5.5. On either route, send `fallback-credit-2026-07-01` on both requests and put the refusal's `fallback_credit_token` on the retry.